"Automatically approve" mode in Claude in Chrome has a defined response to blocked actions. In this mode Claude reviews each action for safety and blocks what it determines to be unsafe. After a block, Claude either looks for a safer way to finish the task or pauses and asks the user directly. If it keeps running into blocks, it switches back to asking for permission for each step.